A portfolio manager at a mid-sized fund keeps running into the same trouble with AI tools: they start a long valuation exercise well, then lose track halfway through. Before trying another model, she wants to know what its maker says it does better. On February 5, 2026, Anthropic published "Advancing finance with Claude Opus 4.6," and its central claim speaks to her complaint. Anthropic said Claude Opus 4.6 was substantially better than other models in the market in three areas: financial reasoning, multitasking, and maintaining focus over longer multi-step tasks. The article also said the model could help professionals make decisions based on accurate information and clear analysis, and that it produces polished deliverables. These are Anthropic's own claims about its model, made at that date.